Two steps in claude.ai give a Claude Enterprise organization access to its token usage and cost through the beta Usage and Cost Analytics API, and the primary owner performs both: turn on the Analytics API, then create a key. Reporting across a parent organization's child organizations calls for a key created at the parent organization level. In either case the key has the `read:analytics` scope.